**The freee plugin for Claude**

Among the plugins in the Claude marketplace on claude.com is one named freee. Its listing describes it as freee's official plugin, and its purpose is to let Claude work with freee Accounting, freee HR, freee Invoice and other freee products. The connection to those products runs through the freee Remote MCP server, so MCP is the route by which the plugin operates the freee API.

The plugin supplies two kinds of material: API references and task recipes. The Japanese part of the listing puts it as "freee API を MCP 経由で操作するためのスキル", a skill for operating the freee API by way of MCP, and adds that it offers a detailed API reference together with a guide to making API calls using freee-mcp.

The skill that the plugin includes is called freee-api-skill. It is built to work with two named components, freee-mcp and freee-sign-mcp.

The breadth of freee-api-skill shows in the freee areas for which it provides detailed API references and usage guides. There are sixteen of them: accounting, HR and labor, invoicing, man-hour management, sales, IT management, fixed assets, receivables management, accounts, outsourcing (contractor) management, surveys, business opening, personnel evaluation, employee master, tax filing, and Sign, which is freee's area for electronic contracts. The English summary names only Accounting, HR and Invoice before adding "other freee products"; the skill's own description spells out this longer list of areas.